Two-step verification by text message, Claude's texted sign-in code, needs a mobile number that is from a supported location and can receive text messages. Landlines don't qualify, and numbers created with a calling app don't either. The number should be one the user expects to keep: without texts at that number, signing in is impossible, and Claude's Support team can't turn two-step verification off on the user's behalf. The feature is on Free, Pro, Max, Ultra, and Team plans, excluding Enterprise-plan organizations and those requiring single sign-on (SSO).